Anthropic's Enterprise AI Transformation Guide warns that integration complexity with legacy systems frequently exceeds initial estimates in AI pilots. It advises building in technical flexibility by starting with manual handoffs between AI and existing systems if necessary, then automating connections as value is proven. In the guide's words, "Perfect integration shouldn't block initial learning."